# Troubleshooting missing and null fields in Get Plugin Usage rows

These entries apply to rows from the Claude API endpoint `GET /v1/organizations/analytics/plugins`, which reports plugin installs and invocations for an organization.

**`user_id`, `rbac_group_id` or `product` is absent.**
Each of these is a grouping field and is present only when the request grouped by that dimension. Add `group_by[]=user_id` for tagged user identifiers (`user_...`), `group_by[]=rbac_group_id` for tagged role-based access control (RBAC) group identifiers (`rbac_group_...`, spelled as in the spend-limits API), or `group_by[]=product` for the surface.

**Grouping by product returns no `chat` rows.**
That is expected. Plugin attribution exists only for `cowork`, `claude_code` and `chat_cowork_unified` (Chat and Cowork unified), so those are the only `product` values this endpoint emits.

**`rbac_group_name` is null while `rbac_group_id` has a value.**
The group was deleted, or its display name could not be resolved. Key reports on `rbac_group_id`, which stays stable, and use the name only as a label.

**A session count is null.**
`claude_code_metrics.distinct_session_plugin_used_count` and `cowork_metrics.distinct_session_plugin_used_count` report the distinct Claude Code or Cowork sessions that invoked the plugin. On aggregated rows where a distinct count cannot be computed, they return null. Don't convert that null to zero, because it marks an uncomputable value.

**`organization_plugin_id` is null.**
The field carries the ID of the organization's own plugin that matches the row, the same ID the Plugins API uses. Null means no match was found or the ID is unknown.

**Usage for your own plugin looks too high.**
Figures reported under an `organization_plugin_id` may also include other plugins that share the name.